Which group is this, which models does it cover, and what numbers apply? A parser of Claude rate limit data gets one field per question. The group's identity is in `group`, which always carries `type` plus an opaque `rlg_`-prefixed `id`. Model coverage is in `models`. The numbers are in `limits`, where each item pairs a limiter name with its configured value, as in this example:

```json
{ "type": "input_tokens_per_minute", "value": 10000000 }
```

Other limiter names include `requests_per_minute` and `output_tokens_per_minute`. Together the fields form one entry, for one rate limit group, in a Rate Limits API response from the Claude Admin API.